A tag cell with stray spaces gets cleaned up on import into TRES Finance, while address case and special characters in names are left alone. The value `" Exchange , Custodian "` is trimmed to:

```json
["Exchange", "Custodian"]
```

A mixed-case address is sent with the case it had in the file, as `setCustomAccountName` takes addresses as-is. Names keep their special characters because TRES labels handle unicode. These rules are set by `tres-import-contacts`, a skill in the TRES Finance plugin for Claude Code.